Claude's memory, in the Claude apps, holds the everyday context that helps Claude work with you. That includes your role, projects and professional context; the people and places in your work and life; how you prefer to communicate and your working style; your technical preferences and coding style; and details of projects and ongoing work. Anthropic applies safeguards to memory and conducts evaluations of it to help keep users safe.